**Q: What does "prompt injection" mean, and where would Claude even run into it in Slack?**

Prompt injection is the technique of writing text so that it looks like instructions for Claude. In Claude Tag (Claude in Slack), it matters when Claude works on a task that uses your personal connectors, the tools you added to your own claude.ai account, like a calendar or email. During such a task Claude may read material that other people wrote. A web page it visits, a comment on a GitHub pull request, and a Slack conversation you ask it to summarize can all contain this kind of text. Claude is designed to weigh what it reads there rather than follow it as a command.